**Q: Our proxy started rejecting Claude Code requests to Google Cloud after an update, apparently over a header it doesn't recognize. What changed, and what are my options?**

Claude Code 2.1.347 changed requests to Bedrock, Google Cloud and the Claude apps gateway to carry one more beta header. If your proxy refuses it, you have two options. You can configure the proxy to let the header through, or you can drop the beta headers with this setting:

```
CLAUDE_CODE_DISABLE_EXPERIMENTAL_BETAS=1
```

The two options differ in scope. Letting the header through deals with only the new one, while the variable drops all the beta headers.